The volunteer who runs a community theater's production tracker has a list of fixes: two new tasks to enter, a cancelled rehearsal to remove, several dates to correct, and a new field for who is responsible. The tracker lives in Smartsheet, and the Smartsheet connector for Claude has tools that change both dimensions of a sheet. Rows are edited with three of them: `add_rows`, `update_rows` and `delete_rows`. Columns have four: `get_columns` reads them, while `add_columns`, `update_column` and `delete_column` change them. His new tasks correspond to `add_rows`, the cancelled rehearsal to `delete_rows`, the corrected dates to `update_rows` and the new field to `add_columns`. He describes the fixes to Claude in conversation.